**Should I just give Claude every tool in the Claude Code Action so it never gets blocked?**

The FAQ for anthropics/claude-code-action advises against that. Its best practice is to be specific with tool permissions and to enable only what is necessary, using the action's `claude_args` input. Tools are allowed there with the `--allowedTools` flag. If a job needs only npm and git, for instance, you can allow just those Bash commands:

```yaml
claude_args: |
  --allowedTools "Bash(npm:*),Bash(git:*)"  # Allows npm and git commands without asking
```

Tools from the two MCP servers that the action configures automatically, the GitHub MCP server and the file operations server, also have to be allowed explicitly through `claude_args` with `--allowedTools`.